Finding that the agents see only a tiny `sample.py` file, and none of your project, suggests that `DOC_TEST_MODE` is set while running Anthropic's Python orchestration mode example for the Claude API (`claude-opus-5-6`). That variable sends bash to a throwaway directory from `tempfile.mkdtemp(prefix="orchestration-")`, which `atexit.register(shutil.rmtree, WORK_DIR, ignore_errors=True)` deletes when the program ends. Leave the variable unset and launch from the project's own directory, remembering that commands there run with no sandbox. The launch location is then captured in `WORK_DIR`:

```python
WORK_DIR = os.getcwd()
```